A ticketing startup's database provider runs the connection pooler for them, so the developer has no way to shut it down. She has just set PgBouncer's `pool_mode` to `session` in the provider's settings to prepare self-hosted Claude Managed Agents for 0.20.0, and she needs her servers to reconnect.

With a provider-managed PgBouncer, or one that is reloaded instead of stopped and started, the Managed Agents servers get restarted immediately after the mode change. Otherwise some API requests fail and sessions can stop answering for several minutes. On Kubernetes:

```bash
kubectl -n cma-server rollout restart deployment -l anthropic.com/role=server
```

On Docker Compose, from the directory of the stack that is running:

```bash
docker compose restart cma-server
```

The Compose service is called `cma-onprem` on 0.15.0 or earlier, so that name replaces `cma-server` in the second command. When the restart is done, she starts a session as a check.